An agent cannot fix in advance how many rounds of tool calls a request will take, so code that loops by hand needs a signal from each Claude API response. While the signal is present, the code executes the tools Claude asked for and calls the API once more with the results. When the signal is absent, the loop exits and the code reads the final text. That signal is `stop_reason: "tool_use"`, tested in Python like this:

```python
while response.stop_reason == "tool_use":
    ...  # execute tools, append results, call client.messages.create() again

final_text = next(block for block in response.content if block.type == "text")
print(final_text.text)
```